`access_type` is an optional body parameter of the Claude API's beta Create User Profile endpoint, and it describes how the platform uses the API for the entity. Its default is `application`, which means that the profile represents an individual end-user of the platform's product. A request that leaves the parameter out therefore gets back `"access_type": "application"`. The other value, `passthrough`, identifies a company to which the platform resells Claude access.